**How an organization gets access to the Claude API**

Suppose a company decides to build a product on top of Claude and needs to know where to begin. Anthropic makes the Claude API available subject to its Commercial Terms of Service, so those are the terms that govern the company's access. The practical first step for any organization interested in building with the API is signing up for an account on the Claude Console.